**`claude plugin details`**

`claude plugin details <plugin name>` is a Claude Code shell command that describes a plugin you have already installed. It prints the `Component inventory`, a list of the plugin's skills and commands, agents, hooks with their events, and MCP and LSP servers. The copy it describes is the installed one, stored under `~/.claude/plugins/cache/<marketplace>/<plugin>/<version>/`.

```bash
claude plugin details <plugin name>
```